Some tasks branch: what comes next depends on a choice, such as whether content is being created or edited. For a task with this kind of branching logic, a skill should lead Claude through each decision point. The name for this approach is a conditional workflow, and the advice comes from `workflows.md`, the workflow patterns reference of the skill-creator skill in the financial-analysis plugin of Anthropic's anthropics/financial-services repository.